**What the value-creation command tells Claude to build**

The value-creation command, part of the private-equity plugin in Anthropic's anthropics/financial-services GitHub repository, directs Claude to load a skill named `value-creation-plan` and then structure a value creation roadmap. Three components are named for that roadmap: an EBITDA bridge (EBITDA is earnings before interest, taxes, depreciation and amortization), a 100-day plan, and a KPI (key performance indicator) dashboard. The instruction reads:

```
Load the `value-creation-plan` skill and structure a value creation roadmap with EBITDA bridge, 100-day plan, and KPI dashboard.
```